**Skills as progressive disclosure for instructions**

Skills apply progressive disclosure, keeping context out of the prompt until the model needs it, to instructions. Parts of a system prompt move behind a skill and load only when a task calls for them, so those tokens stay out of the prompt on Claude API calls until then. Tool search does the equivalent for tool definitions. As with any deferred context, a skill can add an extra call or more tokens downstream, so test the change with an eval.